**Q: Porting our Go service to a Claude 5 model. We never send any thinking option. Anything in the response handling I should review before shipping?**

Review two things. Claude 5 and later models, along with Claude Mythos Preview, think by default when you leave out the `thinking` parameter (`Thinking` in Go and C#), so a response can begin with `thinking` blocks.

First, find content blocks by their `type`, not by where they sit. Code that treats the first block as the answer may pick up a `thinking` block instead.

Second, leave room for thinking in your output limit, since `max_tokens` covers thinking and response text combined. In the Go and C# SDKs that field is `MaxTokens`, and in the Java and PHP SDKs it is `maxTokens`.